**`Can't open MCP settings in a background session` (v2.1.208 to v2.1.212)**

This is an example of the refusal that Claude Code showed from v2.1.208 through v2.1.212. On those versions, a background session, meaning one that runs without its own interactive terminal, refused `/install-github-app`, the `/mcp` settings list, and the authentication actions in the MCP server menu even while a terminal was attached. If you're on one of these versions, run the command from a regular `claude` session or upgrade Claude Code.